An operations engineer at a logistics firm wants a nightly script to work with the company's own Zoom account, with nobody around to click a sign-in button. The zoom-oauth skill in the partner-built Zoom plugin (in the anthropics/knowledge-work-plugins repository) points to Account Authorization, also called Server-to-Server OAuth, which it describes as the flow for backend automation without user interaction.

The script needs the app's Client ID, its Client Secret and the Account ID. It asks for a token in a single request, with the grant type `account_credentials`:

```bash
POST https://zoom.us/oauth/token?grant_type=account_credentials&account_id={ACCOUNT_ID}

Headers:
Authorization: Basic {Base64(ClientID:ClientSecret)}
```

The Account ID travels in the query string. The client credentials are joined with a colon, Base64-encoded, and sent in the Basic Authorization header.